**Why `error_result()` doesn't suit a running call (Claude Rust SDK)**

`error_result()` sets `is_error` on the `tool_result` block it produces. That makes it the wrong base for async tools on the Claude Messages API, since `is_error` and `status` can't appear in the same block. The running result, which tells Claude that a slow tool has started and will report later, starts from `call.result` instead:

```rust
call.result("...").status(ToolResultBlockParamStatus::Running)
```

The string holds the content Claude reads, for example a note that the tests have started.